Excel, Word and PowerPoint share Microsoft's `TaskPaneApp` schema, whereas Outlook uses a distinct one called `MailApp`. For that reason an organization deploying the Claude Office add-in to all four apps generates two manifest files, one per host. In the claude-for-msft-365-install plugin's `build-manifest.mjs`, the Outlook file (mail and calendar) comes from the template `pivot.claude.ai/manifest-outlook-3p.xml` under the host argument `outlook`. The file for the other three apps comes from `pivot.claude.ai/manifest.xml` under the host argument `office`.